**Q: Why won't Claude Code accept the options I'm giving a plugin? The configure command just refuses.**

Check whether your organization blocks that plugin. Claude Code 2.1.337 (December 4, 2026) changed three commands to refuse options for a plugin that the user's organization blocks:

- `claude plugin configure`
- `claude plugin install --config`
- `/plugin install`

Because the change covered all three, switching from the shell commands to the `/plugin install` slash command inside a session doesn't get around it, and neither does the reverse. The condition for the refusal is the organization's block on the plugin, so if that is the cause, rewriting the option values won't help.